An engineering lead builds a sprint review deck in Claude, copies the link and posts it for two teammates. Both reply that they can't open it.

The deck is a Claude artifact, work that has its own page and link, and other people can't open an artifact until it is shared. To share it, he clicks Share at the top right of the artifact and chooses what each person can do. The people he invites need a Claude account.

On Team and Enterprise plans he can also share with everyone in his organization. Anyone there can then open the artifact, even people he didn't send the link to, so he should check what's in it first. If only these two teammates should see the deck, he shares it with just them.